**Q: Our Claude Tag weekly digest only reads our own channel and what's linked there. Can it pull in merged PRs too?**

It can. By default the digest is built from the channel's threads and the tickets and pull requests linked in them, but you can add more sources later with another message. The week's merged pull requests are one example, and another channel is a second. Describe the addition in the channel, and Claude applies it to the routine, the scheduled task that posts the digest, from the next run. Anyone in the channel can make the request, so you don't have to settle every source at setup.